`evaluated_permission === 'deny'` on a Claude Managed Agents tool-use event means the server denied the call under the `auto` permission policy. The reason is in `evaluation.evaluated_permission.reason_code`, either `'high_risk'` or `'indeterminate'`. These calls never enter the confirmation flow: the agent gets an error tool result, and the session keeps running. Sending a `user.tool_confirmation` for one of them returns a 400.